**Q: I assume I can rename any RBAC Group with the Claude Platform Organization API, including the ones our identity provider set up. True?**

Not for those groups. Update RBAC Group changes the name of an RBAC (role-based access control) Group:

```
POST /v1/organizations/rbac_groups/{rbac_group_id}
```

However, groups provisioned by an identity provider, which carry source type `"scim"`, cannot be modified via the API, so this call is not a way to rename them. Groups you created through the API have source type `"direct"` instead, and the `"scim"` restriction does not describe them.